**Worked example: testing a Claude Code mod that logs through `telemetry`**

In Claude Code, a mod is a plugin built from hooks over the engine object `$`, and one mod can call a noun that another mod added to `$`. Take the `diff` mod calling `$.telemetry.log(…)`, where the `telemetry` mod owns the contract for that noun, the file `telemetry/types/index.d.ts`.

At the type level nothing extra is needed. Since `mods/tsconfig.json` includes `*/types/**/*.d.ts`, the call in `diff` is typed against the contract in its current form, and `diff` holds no copy of it. A helper that needs one of the types by name imports it from `telemetry`'s folder by path.

The tests, which sit in the mod's `tests/` folder and run with `claude plugin test mods/diff`, need two more pieces.

The first is a provider. The test seats an inline plugin whose `engine.create` hook adds the noun to `$`. When no provider is loaded, the `$` build refuses the hook and names the noun that nobody provides.

The second is an answer for the calls, registered in the same way as an answer to one of the engine's own calls:

```ts
on('telemetry.log', ($, e) => ({ value: undefined }))
```

This hook runs above the provider's own method. The type of `e` comes from the engine's event when `claude-code.d.ts` declares one, which it does for `telemetry.log`. For an event that `claude-code.d.ts` leaves undeclared, `e` is typed by the noun's contract.